Hana manages client work at a design agency. One project has moved to a different team, and she wants to change that single label without wiping the other labels already on it.

The Claude beta API handles a project's tags on one path, reading with `GET` and changing with `POST`:

```
GET  /v1/organizations/apps/projects/{claude_project_id}/tags
POST /v1/organizations/apps/projects/{claude_project_id}/tags
```

The update is a merge, not a full replacement. It sets or removes tags and folds those changes into the tags the project already has, and any key the request does not name keeps its value. Hana therefore names only the team key in her `POST`. She can run the `GET` afterwards to see the project's tags with the change applied.